The server API key of self-hosted Claude Managed Agents is generated during setup. Its job matches that of a familiar credential. With the hosted service, which is Managed Agents as Anthropic runs it, requests are authenticated by a Claude API key. With the service running on your own infrastructure, the server API key fills that role and authenticates requests to your server.